**Q: When an agent views a customer's page through the Zoom Cobrowse SDK, can particular fields be hidden from them? And what does the agent see instead?**

Particular fields can be hidden with the `piiMask` setting, which the Zoom plugin's get-started guide (anthropics/knowledge-work-plugins) describes as data masking. It goes in the settings object passed to `ZoomCobrowseSDK.init`. The guide's example sets `maskType` to `'custom_input'`, lists CSS selectors in `maskCssSelectors`, and gives an HTML attribute in `maskHTMLAttributes`:

```javascript
const settings = {
  piiMask: {
    maskType: 'custom_input',
    maskCssSelectors: '.sensitive-field, #ssn, #credit-card',
    maskHTMLAttributes: 'data-sensitive=true'
  }
};
```

On the agent's side, masked fields appear as asterisks, which you can confirm when testing a session.